Operations cannot be reordered once created, so they have to be made in `op_seq` sequence, within one setup per `setups` row whose stock and stock-to-leave are set explicitly. Ahead of that, and again when the CAM step finishes, the bodies and sketches in the Fusion model are listed and compared with `bodies_after` / `sketches_after` in the geometry estimate; an unlisted item fails the step. These are the first two steps of the CAM path in quote-build, the quoting skill of the Claude for Manufacturing plugin.